**Q: Once Claude Security's early reachability audit finds misplaced pre-auth code, it patches it for me, correct?**

No. In this audit, stage 2 of the attack-surface-analysis skill in the Claude Security plugin for Claude Code, designing and applying a change is out of scope. Its findings are unintended-early items (code reachable early without needing to be), every state-ordering gap, and boundary bookkeeping defects. For each one, the skill tells Claude to name the smallest change that would fix it: add the state guard, check state before parsing, gate the dispatch, or record the crossing. Intended-early items, whose function requires early execution, are handled differently. They cannot be moved, so they head the audit-attention list and earn scrutiny in proportion to their exposure.